A regional sales manager at a furniture company keeps her order history, returns and customer notes in Databricks. She wants Claude to help her plan next quarter, but she does not want its answers to float free of the company's actual numbers.

The Databricks Genie connector, listed on the Claude marketplace, is built for this case. It makes Databricks Genie available to Claude as an agentic analytics tool, and it does so over MCP, the protocol through which Claude calls the connector's tools. The listing states its purpose in one line: "Ground your agent in Genie's trusted data insights." To start, she opens the connector's page at claude.com/marketplace/plugins/databricks-connector and chooses "Add to Claude". From then on, Claude can turn to Genie for analysis of her data in Databricks.